A server with no tool restrictions still gains a new object when a Claude Messages API request leaves the deprecated `mcp-client-2025-04-04` version of the beta MCP connector. In the old format, a remote Model Context Protocol (MCP) server with all tools enabled looked like this, with no `tool_configuration`:

```json
{"type": "url", "url": "https://mcp.example.com/sse", "name": "example-mcp"}
```

The migrated request adds an entry to `tools` that has a type and the server's name:

```json
{"type": "mcp_toolset", "mcp_server_name": "example-mcp"}
```

This is an MCPToolset without `default_config` or `configs`, the equivalent of the old all-enabled setup.